**Respond automatically** and **Always awake** are the claude.ai names of two Claude Tag reply modes, whose `type` values in the Claude Tag API (beta, Claude Enterprise organizations only) are `automatic` and `always_awake`. In both, Claude reads the Slack channel and replies when it can help. One behavior separates them: `automatic` lets Claude stop reading a quiet or busy channel on its own, while `always_awake` means that Claude doesn't stop reading on its own. The `always_awake` mode might not be available in a given channel.